**Q: Our requests are mostly cache reads and the organization's input-token limit has plenty of room, yet one workspace keeps getting rejected. I thought cache reads never counted?**

They count for one limiter type. If the workspace has an `input_tokens_per_minute` limit, set through the Claude API's Set Workspace Rate Limits endpoint, cache reads count toward it. That limit can reject requests that read mostly from the cache while the organization's limit still has room. On current models the organization's input-token limit is usually `input_tokens_per_minute_cache_aware`, which does not count cache reads.

A workspace limit of either type applies alongside the organization's limit, not in place of it. To remove the workspace override, send this body to `POST /v1/organizations/workspaces/{workspace_id}/rate_limits/{rate_limit_id}`:

```json
{"limits": [{"type": "input_tokens_per_minute", "value": null}]}
```